Mei, a product manager, connected Linear and Google Drive to Claude last month. Since then she has started every message with a reminder such as "use Google Drive for this," assuming that Claude would otherwise ignore her apps. She even keeps those openers in a note for pasting.

That habit isn't required. A connector links Claude to an app so that it can retrieve data and take actions there, and once an app is connected, Claude can bring it into a conversation on its own when it fits what the person is asking for. Mei can simply describe the task, such as finding last quarter's launch plan among her files, and Claude can draw on a connected app that suits the request without her naming it every time.